A graduate student is building an agent on the Claude API to read long literature reviews on aging research, and she wonders whether she can let every document pile up in the conversation. The Claude Cookbook notebook on context engineering, published March 20, 2026, tested that approach. Its baseline research agent ran with no context management, meaning nothing was summarized or dropped along the way. The agent read eight documents and finished in five turns with 335,279 tokens of context according to API usage. The run stayed inside a 1M-token window, the size that Claude Sonnet 4.6 and Claude Opus 4.6 provide, and never hit a hard limit. A job of similar size can therefore finish unmanaged on a 1M window. It still carries every document on each turn, and the API's compaction, tool-result clearing and memory features exist to reduce that load.